**Can someone paste the full upgrade command for rolling out a corrected tunnel ID, status checks included? Helm, not Argo CD.**

This is the command for a Claude Enterprise MCP tunnel whose server certificate the setup component issues. Replace the two placeholders with the chart version and digest that you recorded:

```bash
helm upgrade mcp-tunnel \
  oci://us-docker.pkg.dev/anthropic-public-registry/charts/tunnel:<chart-version>@<chart-digest> \
  -n mcp-tunnel \
  -f values.yaml --set setup.force=true &&
  kubectl -n mcp-tunnel rollout status deployment/mcp-tunnel &&
  kubectl -n mcp-tunnel get pods -l app.kubernetes.io/component=gateway
```

The two `kubectl` commands, joined with `&&`, report the rollout status and list the gateway pods. The same command serves a corrected domain. Prepare it before you remove the stored domain from the `mcp-tunnel` Secret and run it immediately afterward, since new pods can't start until setup passes. An install with another name uses that name in place of `mcp-tunnel`.